After a three-day internal hackathon, a robotics manufacturer on Claude Enterprise is left with hundreds of throwaway chats and test uploads. A developer's script can already list them all, but removing them is still a manual chore, because the script's credential was set up for reading.

The Compliance API treats deletion as a separate permission. Reaching content endpoints such as chats, files and projects takes the `read:compliance_user_data` scope, and deleting content takes `delete:compliance_user_data` as well.

The developer asks the primary owner or an organization owner to create a Compliance Access Key in claude.ai with both scopes:

- `read:compliance_user_data`
- `delete:compliance_user_data`

A Console Admin API key is no substitute, since content endpoints require a scope that only a Compliance Access Key can carry. Standalone Claude Console organizations, which have no parent organization, cannot create a Compliance Access Key.